A latency dashboard at a logistics startup shows that "tools" are slow, and Devraj cannot say whether the delay comes from his own `get_weather` function or from the web search that Anthropic runs.

In a combined OpenTelemetry trace, built from Claude SDK spans plus API spans sent to a Console telemetry destination, the span name and position answer this. A tool that the SDK's tool-runner helper executes in his process appears as an SDK INTERNAL span named `anthropic.custom_tool_use <name>`, such as `anthropic.custom_tool_use get_weather`, directly under `anthropic.messages.tool_runner`. A server-side tool appears as an API span named `anthropic.tool_use <name>`, such as `anthropic.tool_use web_search`, nested under the SERVER `anthropic.messages.create` span of the request that used it.

Devraj builds one panel per name prefix. Both kinds of span are in beta, so names can change between versions, and API spans are available on the Claude API only.